The tool result "woke: 60s timeout" means that an agent in the Claude Cookbook's async multi-agent orchestration recipe waited 60 seconds without being woken by a message. The alternative result, "woke: new messages", means the agent's event in the message hub was set in time. Both come from one Python call:

```python
await asyncio.wait_for(hub.event[name].wait(), timeout=60)
```

During the wait the hub shows the agent as "idling", and after either outcome the status returns to "active". This logic is how the recipe implements its `wait_for_message` tool.